Imagine that Claude fetches three pages directly, then calls a client tool, and your application replies with a message made up only of `tool_result` blocks. Those three fetches still count, because the Messages API treats that reply as part of the same turn; resuming after `pause_turn` is treated the same way. With `max_uses` set to 5 on the web fetch tool, two fetches would remain. Earlier-request fetches are left out of the count only if Claude ran them from code execution through dynamic filtering. Under Resumable Messages (beta), a resumption token makes `max_uses` apply per request instead.